**Q: I'm new to agents, and a friend warned me that they can be tricked by sneaky text they read. Has Anthropic done anything about that for Claude Duet?**

Your friend is describing what Anthropic calls hidden instructions and prompt injection, and Anthropic says Claude Duet has defenses against them. Claude Duet is Anthropic's app where Claude works as a proactive agent across a user's connected apps, and it has a virtual machine with its own browser. According to Anthropic, Claude Duet's defenses against hidden instructions and prompt injection come from the company's browser-use research. Anthropic also says its models and safeguards cover this risk more broadly. The company has stated that it is continuing to develop and strengthen Claude Duet's protections.